Getting from a private trial to real customers follows a set order for a Linked billing app on Claude Platform (beta). First, named test users try the app by linking their organizations. Next, the developer proves the app's domain and publishes, and then Anthropic carries out its review, unless the developer's organization is invoiced for API usage. Eligible customers in general can link only once the app is live, which the OAuth apps page shows as **Active**.